# Scripts Versus Prompts in Spotify's Fleet Management

Fleet Management is Spotify's framework for changing code in many repositories at once. Anthropic's case study of Spotify describes how it worked before and after the company added a background coding agent built on the Claude Agent SDK.

| | Scripted transformations | Claude-based background agent |
|---|---|---|
| How a change is expressed | A deterministic script using abstract syntax tree (AST) manipulation or regex patterns | A plain-text description of the transformation |
| Who can write it | Engineers with specialized scripting expertise | Engineers who can describe the change in natural language |
| Typical reach | Mostly simple modifications | Complex migrations that were previously challenging to automate |

Under the scripted approach, semantic migrations, meaning those that require understanding context and making judgment calls, stayed manual and labor-intensive. The case study names three kinds of harder work that the agent took on: converting Java AutoValue classes to Records, managing framework upgrades that contain breaking changes, and making configuration updates that depend on awareness of the codebase.

Prompts reach the agent by two routes. A large-scale migration has its prompt version-controlled in Git, and Spotify's internal orchestration triggers the Claude Code agent to carry out the transformation across repositories. An individual task goes through an internal Slack bot, which starts the agent in the background. Hundreds of Spotify engineers were interacting with the agent when the case study was written.

Max Charas, Senior Staff Engineer at Spotify, described the difference in speed: "Our engineers are now able to execute fleet-wide migrations at a pace that simply wasn't possible before." He called this a promising sign of how AI can reduce the complexity of maintaining large code bases.